In a code review, one colleague argues that the status feed of a museum loan tracking agent can be switched off whenever interleaved thinking is not in use. The agent runs on `claude-opus-5-6`, and the feed shows the notes Claude writes ahead of its tool calls.

Those notes are progress updates, in beta on Claude Platform, and they are independent of interleaved thinking. They appear with it or without it, and one response can contain both. The feed should stay on in both configurations.

When both are present, an update is still its own `thinking` block, placed after any reasoning block and directly before the `tool_use` or `server_tool_use` block it introduces. To keep the two apart, the agent sends thinking `display: "updates"` with the `thinking-display-updates-2026-08-18` beta, under which every `thinking` block that has text is an update.